**The Claude Desktop sidebar during a long task**

The sidebar in Claude Desktop lets a user start another task while one is already running. This is useful when Claude is organizing a full desktop, which takes a while. The running task has a dot or icon beside it in the sidebar, and that marker changes when the task needs attention. The desktop app should stay open so that Claude can keep reaching the files it is sorting.